**Designing data screens for custom-code Databricks Apps**

A developer writing a custom-code Databricks App in AppKit/React may need to lay out a KPI or overview page, a report, a chart, a table, or a Genie/chat data assistant, and to know which AppKit components fit each one. Planning the UX of such data screens and tying it to concrete AppKit components is the purpose of a skill in the Databricks plugin for Claude named `databricks-app-design`.